**Q: New to this. How much can I send to Claude Sonnet 4.6, how long can its reply be, and can it look at screenshots?**

Claude Sonnet 4.6 has a context window of 1M tokens and a maximum output of 128K tokens. Tokens are the units in which text is measured and priced. The 128K figure is the limit on the synchronous Messages API, while the Message Batches API has a higher limit in beta.

Screenshots work, since the model takes both text and images as input. What comes back is text: Claude Sonnet 4.6 can read an image you send and answer about it in words, and its input-to-output support is text and images in, text out.